Seven patent-focused skills arrive together in one Claude marketplace plugin from Patsnap: ip-novelty-search, ip-fto-search, ip-eou-investigation, ip-innovation-harvesting, ip-portfolio-analysis, competitive-patent-analysis and patent-search-report-reviewer. Alongside them comes a connector, Patsnap IP, whose connection goes to connect.patsnap.com. This bundle of a single connector and seven skills is what the Patsnap IP Plugin contains.